**Q: I've been burned by tools that are slow or that pad their output with made-up scores. What does Reddit MCP Buddy say about speed and data quality?**

The Claude marketplace listing for Reddit MCP Buddy, a plugin for browsing Reddit in Claude Desktop, addresses both points. On speed, it advertises "Smart Caching," described as "Fast responses with intelligent caching." Caching means keeping fetched results so they can be reused. On data quality, it advertises "Clean Data," described as "Only real Reddit data, no fake metrics." Both statements are the listing's own claims about the plugin, given among its reasons to choose Reddit MCP Buddy.